Expected answers can be exposed to an agent even when the task text gives nothing away. They may remain in commit history from when the task was built, in a checked-out repository, in a sandbox file or in a grader prompt visible to the agent. For an agent with a web-search tool the web counts too, except where finding the answer online is the task's purpose. Claude checks all of these locations when auditing an eval with the eval-audit-and-sweep skill from the anthropics/cwc-workshops repository, under the item "Ground truth not reachable by the model."